Knowing where large language models succeed and where they fall short takes an accurate mental model of them. A learner can build one by studying next-token prediction, knowledge, working memory, steerability, and context limits. Those five subjects make up a free course from Anthropic's education team on Claude Academy, titled "AI capabilities and limitations".